A financial analyst named Tomás inherits a forecasting model from a colleague who has left the company. The figure on the summary tab looks wrong. It comes from a formula with several functions wrapped inside one another, and that formula pulls from an assumptions tab, which in turn pulls from a tab of raw sales data. He has been tracing the chain by hand, clicking from tab to tab and keeping notes on paper.

Claude in Excel, which Anthropic also calls Claude for Excel, fits this job because it understands a user's entire workbook. That understanding covers nested formulas, meaning formulas with functions placed inside other functions, and it extends to dependencies across multiple tabs, where cells on one tab rely on cells on another. Tomás installs Claude for Excel to use it with the inherited model, whose difficulty is exactly this mix of nesting and cross-tab links.